**Q: Two timeout fields on the Inference hooks config event, `prompt_verdict_timeout_ms` and `final_verdict_timeout_ms`. What's the difference, and what unit?**

Both are numbers of milliseconds, and they cover different verdicts. They appear on the `inference_hooks_config_updated` activity, which the Compliance API feed (`GET /v1/compliance/activities`) records when an organization's Inference hooks configuration is created or updated.

The field `prompt_verdict_timeout_ms` is how long inference waits for the Inference hooks verdict on the prompt. The field `final_verdict_timeout_ms` is how long inference waits for the Inference hooks verdict on the response, so "final" in the name refers to the response side. A value of 1000 in either field would mean a one-second wait.